**Q: Running our checks takes several commands in the right order, plus knowing how the environment is set up. How do I make that something Claude can run by itself?**

Wrap the whole sequence in a single target, such as `make test` or `npm test`, and make that target exit non-zero on failure. Claude Academy's AI-native SDLC playbook recommends this for any check that takes a sequence of commands and some environment knowledge today.

Then tell Claude about it in CLAUDE.md, the file that holds your instructions for Claude. In its Commands section, list each command along with an example of a healthy output. For a build target such as `make build`, a healthy run might finish with the line "Build succeeded". Claude then has one command to run and a sample of what success looks like.